Nine models can show progress updates, the status notes that Claude writes between tool calls: Claude Sonnet 5.5 and 5.6, Claude Opus 5.5 and 5.6, Claude Fable 5, 5.1 and 5.2, and Claude Mythos 5.1 and 5.2. All nine have the Messages API beta on the Claude API and on Microsoft Foundry (hosted on Anthropic). The same set applies to Claude Models on Google Cloud, in both the Anthropic managed and Google managed offerings.